**Limits of a message `style`**

The message `style` that a Claude Code mod passes to `$.theme.set` reaches only the parts named by its five keys: `Text`, `Heading`, `UserMessage`, `AssistantMessage`, and `ToolUse`. Other parts of the Desktop app's Code tab keep the app's look. Examples are permission prompts, the questions Claude asks in a dialog, code blocks, and the prompt box. The style itself needs Claude Code v2.1.329 or later in the Code tab.